Eligibility, not token price, separated the two models that Anthropic released on November 9, 2026 for long-horizon agentic work and demanding reasoning. A million tokens (MTok) of output cost $40 USD on either one, and a million tokens of input cost $8 USD. One of them was open only to organizations that had been verified through Anthropic's verification programs, the Cyber Verification Program being an example. That restricted model was Claude Mythos 5.2, ID `claude-mythos-5-2`. Its counterpart was Claude Fable 5.2, ID `claude-fable-5-2`.